**A loop that reaches every project attachment**

One request may not cover all of a claude.ai project's attachments, so a Claude Enterprise client repeats it, authenticated with a Compliance Access Key, and feeds each response's `next_page` token into the `page` parameter:

```bash
curl --fail-with-body -sS -G \
  "https://api.anthropic.com/v1/compliance/apps/projects/{project_id}/attachments" \
  --data-urlencode "page=$NEXT_PAGE" \
  -H "x-api-key: $ANTHROPIC_COMPLIANCE_ACCESS_KEY" \
  -H "anthropic-version: 2026-10-21"
```

Collect the entries in `data` each time, and stop only when `has_more` is `false`. A short or empty page can arrive while more results remain. The Compliance API endpoint being paged here is List project attachments.